**How much work is the Okta half of Claude API federation? A rough sequence would help me plan the afternoon.**

One common path for Workload Identity Federation, where a workload swaps an Okta JWT for a short-lived Anthropic token, has six steps:

1. Create an **API Services** app integration.
2. Configure client authentication.
3. Set the audience to `https://api.anthropic.com`.
4. Grant a scope that the app can request.
5. Create an access policy that allows the app to request that scope.
6. Optionally, add custom claims.

The exact navigation depends on your Okta org configuration and admin console version. This sequence is also only one way to configure Okta, so make your setup follow your company's guidance and security practices.